**I ran `cargo add anthropic`, got a 0.0.x version, and none of the official examples compile. Is 0.0.x just an early build of Anthropic's SDK?**

It is a different library. Versions 0.0.x of `anthropic` are a community crate with its own interface. The official Claude API Rust SDK, which is in beta, begins at `anthropic` 0.1.0.

Cargo picks 0.0.x when either your toolchain or your project's `rust-version` setting is too old. The official SDK requires Rust 1.94.1 or later. Remove the wrong crate, update whichever of the two is outdated, and add the crate again:

```bash
cargo remove anthropic
# update the toolchain or rust-version, then:
cargo add anthropic
```